**Q: Some of my custom tool calls hang. Who's supposed to decide when to give up, and is the call gone for good once I do?**

You decide. For a Claude Managed Agents session with async tools (beta, header `managed-agents-2026-04-01`), set your own time limit for each call that your code answers. When a call reaches that limit, stop the work and send an error result.

Ending one call doesn't mean that the tool is finished with. The agent might call the same tool again afterward, so a repeated call has to be safe. For a deploy tool, that could mean checking whether the earlier deploy is still running or already completed before starting another one.